**Q: Any way to poke at Airflow from the terminal with Astronomer Data Agents? What's the command called?**

The tool is `af`. It is a command-line (CLI) tool that the Astronomer Data Agents plugin for Claude provides for terminal-based interaction with Apache Airflow. The plugin's marketplace listing gives four examples of what its commands do: listing DAGs (Airflow's pipeline definitions), triggering runs, inspecting task logs, and checking environment health. According to the listing, all of this can be done without leaving your coding session.